**Ops will inject credentials at deploy time. Which variable or property names does Anthropic's Java client look for?**

Create the client with `fromEnv()`, and the Anthropic Java SDK reads its configuration from outside your code:

```java
AnthropicClient client = AnthropicOkHttpClient.fromEnv();
```

It recognizes the JVM system properties `anthropic.apiKey`, `anthropic.authToken` and `anthropic.baseUrl`, and the environment variables `ANTHROPIC_API_KEY`, `ANTHROPIC_AUTH_TOKEN` and `ANTHROPIC_BASE_URL`. Those cover the API key, an auth token and the base URL of the Claude API.

If both forms of a setting are present, the system property wins over its matching environment variable. For credentials, have ops use the environment variable rather than a `-D` flag, because other users of the same machine might be able to read the command line.